**Q: Our old specs and research notes live in one place and our mockups in another. Does Anthropic's product-management plugin have a way to reach docs and designs, or is it just tickets?**

It covers both. The product-management plugin in Anthropic's knowledge-work-plugins repository includes two MCP connections, meaning links to outside tools, for this material.

Notion is the included knowledge base. The plugin's README says that it is for existing specs, research, and meeting notes. Figma is the included design tool, and its stated purpose is design context and handoff.

Knowledge base and design are separate categories among the plugin's seven, and tickets fall under a third, the project tracker. If your documents are not in Notion or your designs are not in Figma, the plugin's CONNECTORS.md file lists alternative tools for each category.